A presentation specialist has a folder of finished graphics and nine blocks of company background text. He has to decide which picture accompanies which block.

Anthropic's initiating-coverage skill, in the equity-research plugin of the financial-services repository, makes the pairing in Step 5 of Task 5 (Report Assembly). The text comes verbatim from the Task 1 research document, and the charts come from Task 4. The company description gets company overview charts, and the company history gets a timeline chart. Management bios get an org chart if one is available. Products & services take product portfolio charts, customers & GTM take customer segmentation charts, and the industry overview takes market size evolution charts. Competitive positioning charts go with the competitive landscape, and TAM sizing charts with the TAM analysis.

The ninth block, the risk assessment, has no chart assigned in this list. It is formatted as the Investment Thesis & Risks section.